**Q: Our gateway adds the Google credentials to each request on its own. Can I stop Claude Code from sending a Google token when it uses Claude Models on Google Cloud (Anthropic managed)?**

Yes. Set `CLAUDE_CODE_SKIP_ANTHROPIC_GOOGLE_CLOUD_AUTH` to `1`, and Claude Code sends no Google access token with its requests. For example, in your settings `env` block:

```json
{
  "env": {
    "CLAUDE_CODE_SKIP_ANTHROPIC_GOOGLE_CLOUD_AUTH": "1"
  }
}
```

The variable is optional and is meant for your situation, in which a gateway attaches the Google credentials itself. To point Claude Code at the gateway's address, use the separate variable `ANTHROPIC_GOOGLE_CLOUD_BASE_URL`.